Analysts at a transit authority want Claude to work with their Microsoft 365 content. Omar, the organization owner, opens the settings and finds that he needs two IDs that he has never been given.

The Microsoft 365 connector in Claude for Government is the right feature, since a connector lets Claude reach another service. Its setup starts in Microsoft Entra, before anything is entered in the Claude for Government web portal. An Entra administrator does three things: registers an application, approves its permissions, and sends the Claude for Government administrator the tenant ID and the client ID.

Omar's first step is therefore a request to the authority's Entra administrator. Once the tenant ID and client ID arrive, he pastes them on the Config page, under Integrations, in Microsoft 365. He also needs to know what Entra approved, because the connector's Access setting must match it.